A default request for a workspace's Claude rate limits shows only the overrides stored on that workspace and omits anything inherited from the organization. Adding `include_inherited=true` brings in the inherited values. To tell the two apart, the Rate Limits API's workspace endpoint labels each limit with `{"type": "organization"}` when inherited or `{"type": "workspace"}` when overridden, in a field called `source`.